Claude for Government is Anthropic's platform for delivering Claude's coding and agentic work capabilities to public sector agencies through a FedRAMP High authorized environment. On September 30, 2026, Anthropic announced that the platform was generally available to federal and state agencies. Before that announcement, Claude for Government had been in public beta since July.